**Why a subscribed MCP client should still poll**

A client can hold a stale tool list even though it subscribed to changes. A notification like `notifications/tools/list_changed` might never leave the server or never reach the client, and the risk is notable when the transport reconnects. To preserve freshness, a Model Context Protocol (MCP) client should poll the server in addition to listening for notifications. MCP names this absence of a delivery guarantee best effort.